Several teams at Ingrid's company want automated checks of their claude.ai plugin marketplaces. Some would test GitHub repositories and others would upload `.zip` files, and Ingrid has to work out how many checks can run at once.

The number to plan around is 10 requests per minute per organization. That is the rate limit for Validate Plugin Marketplace Repository (`POST /v1/organizations/plugin_marketplaces/validate_repository`), and Validate Plugin Marketplace Archive shares it. Six repository checks and four archive checks in one minute therefore use the whole allowance for the organization. Each validation request also counts toward a second limit, the 300 per minute that Plugins API `GET` requests share, even though the repository check is a `POST`.

Ingrid should space the teams' calls to stay within both limits. The Plugins API is available only to Claude Enterprise organizations, not to Claude Platform (Claude Console) organizations or those with HIPAA readiness enabled.